The monitoring schedule in the clinical-trial-protocol skill (Anthropic's anthropics/healthcare repository, protocol Section 10.7) has three kinds of visit. A site initiation visit takes place before the first participant is enrolled. Periodic monitoring visits follow at a frequency based on risk and enrollment rate: monthly or quarterly for high-risk studies, quarterly or semi-annually for moderate-risk studies, and semi-annually or annually for low-risk studies. A close-out visit happens after the last participant completes the study.